**Plugin name conflicts in Claude Code**

A name conflict arises in Claude Code when a developer has the same plugin from two routes: installed by Claude Code managed settings and synced from their claude.ai account. Claude Code loads one plugin per name. It loads the copy that managed settings install and reports the synced copy as not loaded. This can happen when a Team or Enterprise organization rolls out its plugin through both routes.